A personal-training app on the Claude API runs long coaching conversations about workouts, meals and progress. Its developer has decided the history should be condensed on the server and finds that there are two ways to set this off.

Both are forms of compaction, the server-side edit that summarizes a conversation and continues from that summary. One form is on-demand compaction; the other is the token-threshold form. Where a platform offers on-demand compaction, Anthropic's documentation prefers it to the token-threshold form. Availability is the condition, so the developer should first check the Compaction documentation page for the feature's status and the platforms that support it, and pick on-demand if his platform is covered.

Whichever form he uses, compaction pays only in sessions long enough to need it, and the summarization call is billed like any other request, showing under `usage.iterations`.